**Q: If I sort or filter a shared Claude sheet, will it change the view for everybody?**

That's your choice. In Claude Sheets (beta), both sorting and filtering can apply to just yourself or to all users of the sheet.

To sort, right-click a cell and open the sort menu. Select "Custom sort" when you need to sort by several columns. To filter, right-click a cell in a table and select "Filter." If you can edit the sheet, you can also describe the filter in words by typing which rows to show, like "overdue" or "top 10 by revenue." When Claude does that work, it counts toward your plan's usage limits.